**Runbook: rolling out EFS customer-owned storage to many workspaces with the `ant` CLI**

*Scope.* This runbook covers customer-owned storage on Amazon S3, the Enterprise Frontier Safeguards (EFS, beta) feature that keeps a workspace's Sealed Safety Data in a bucket in your cloud account. The Claude Console can do the setup, but the Admin API is the useful route when the job is scripted or spans many workspaces.

**1. Do the Console step.** The API handles most steps, with one exception. The setup file comes from the Claude Console, and an Organization Admin is the person who gets it.

**2. Obtain the credential.** Each request needs an access token that has the `org:admin` scope, and the account that owns the token must have the admin role.

**3. Register and check the bucket.** The Admin API can register, check and attach an S3 bucket. It represents the bucket as an External Storage. That resource is Anthropic's record of the bucket; the bucket remains a separate thing in your cloud account.

**4. Attach, adding the beta flag.** Attach and detach requests are workspace requests that set `inference_data_privacy`, and the CLI leaves the EFS beta header off them. Add this to each such command:

```bash
--beta efs-2026-10-01
```

The SDKs omit the header on these requests too, so a script written with an SDK passes `efs-2026-10-01` explicitly. The first successful attach ties the bucket to this Anthropic organization, a tie to treat as permanent, so verify the organization beforehand.

**5. Read refusals.** If the API refuses a request, `ant` prints the entire response body. Find `error.details.error_code` in that output before retrying.